An alumna who manages products at a streaming company has agreed to meet Noor for coffee next week. Noor's draft questions are generic, and she isn't sure which parts of her own experience are worth bringing up.

She has already built a career plan with Claude, so she can continue that conversation and ask for coffee chat preparation. Claude can research the company's product philosophy and competitive positioning, then produce a prep sheet with informed questions and the parts of her background to highlight.

Her follow-up could say: "I'm meeting a product manager from the streaming company next week. Research the company's product philosophy and competitive positioning, then create a prep sheet with questions that help me understand their challenges and the aspects of my background that matter most." Claude can also help research the role context and the industry.